Linked billing, the Anthropic beta feature that charges a platform's Claude requests to a customer's linked Claude Console organization, has a restriction on code execution. A customer-paid request, meaning one billed to the customer, can't use billable code execution, and the API answers such a request with a 400 error. The platform sends those requests as platform-paid instead, so the cost falls on its own organization.